A text adventure game tells Claude which chapter the player has reached. To keep the history tidy, the developer deletes the previous chapter notice each turn and inserts a freshly worded one. Each notice is a `role: "system"` message, the mid-conversation operator instruction available on Claude API models that accept system messages.

On models with preserved thinking, such as Claude Fable 5.2, this cleanup does damage. Deleting or rewording a system message makes the thinking after it invalid, and the request can then get a 400 error.

Two habits solve it. The game sends a system message only when something has changed, here when a new chapter begins. It then leaves that message in place, word for word, for the rest of the conversation. When chapter three starts, the chapter two notice stays where it was, and the new notice is appended after the newest user message.